A research nurse helping draft a trial wonders how anyone will know whether participants actually take their tablets at home. The clinical-trial-protocol skill in Anthropic's GitHub repository anthropics/healthcare covers this in Step 3 (file `references/03-protocol-intervention.md`), which tells Claude to write protocol Section 6.5, Study Intervention Compliance, at a target of 30 lines.

The monitoring methods are matched to the type of intervention. Oral medications use pill counts of returned pills, a daily participant diary and pharmacy dispensing records, so these are the ones the nurse needs. IV or injectable products use direct observation, since they are administered in clinic, together with infusion logs. Devices use device interrogation (if applicable), a device diary and follow-up assessments. The skill also lists pharmacy records review and tracking in the IWRS, the Interactive Web Response System. The resulting protocol is preliminary and is not an FDA or IRB approval.